**Q: A colleague told me Notion's Eric Liu thinks coding agents and agents for things like sales decks are fundamentally the same. Did he really say that?**

A: He did. Discussing Notion's use of Claude Managed Agents with Anthropic, product manager Eric Liu said, "Underneath, all agents are basically coding agents," and he argued that this unlocks many non-coding use cases. His example was a marketing or sales presentation: you take knowledge and generate an artifact, whether a PDF, slides or something else. Liu's view is that synthesizing information into an artifact is roughly the same workflow that works really well in coding, and he said Notion is seeing that transition into the rest of knowledge work.